Ramp, a financial operations platform, developed extensions to Claude Code that connect it to the company's testing frameworks through the command-line interface. Claude Code can be invoked from the terminal and can process standard input/output streams, much as traditional developer tools do. According to Anthropic's customer story, Ramp engineers use this to pipe inputs and outputs between Claude Code and their test frameworks, automating the repetitive cycle of writing code, creating tests and fixing errors.